Section 10 of a protocol generated by the clinical-trial-protocol skill is titled "Supporting Documentation and Operational Considerations." The skill, published in Anthropic's anthropics/healthcare GitHub repository, tells Claude to write this part at about 400 lines. It opens with 10.1 Informed Consent Process, allotted 50 lines, followed by 10.2 Study Discontinuation and Closure, also 50 lines, and 10.3 Confidentiality and Privacy, at 40 lines. The length targets appear in the step file `04-protocol-operations.md`.